**Q: Main parts of the CLI chatbot in the Vertex AI course on Claude Academy?**

There are two. In the Claude Academy course "Claude with Google Cloud's Vertex AI", the command-line chatbot consists of an MCP client and an MCP server, where MCP stands for Model Context Protocol.

- The **MCP client** handles user interactions and communicates with Claude.
- The **MCP server** provides tools for reading and updating documents.

So when you're deciding where a piece of logic belongs, anything about talking with the user or with Claude goes in the client, and the document tools go in the server. The course builds both components for educational purposes; real projects typically implement only one of them.